A director trimming costs on a rewrite spots a stage where two reviewers attack every translated file. The compiler will catch mistakes anyway, she reasons, so the stage looks like an easy cut.

Run 1 of the Claude Code Migration Kit (toml 0.10.2, Python to TypeScript, 2026-06-10) made that cut for budget reasons. It skipped Step 3's two-adversarial-reviewers-per-file pass and relied on the implementer, in-loop tsc and parity only. The run notes list this among deviations that a production run must not take. The cross-file type conflict that reviewers would have caught landed in the compile step instead. With tsc, the TypeScript compiler, that cost seconds, but the notes say it is expensive in a cargo-class target. They call the outcome the strongest evidence in this run that the review stage earns its cost.